**Our design review says "tunnel TLS protects us from the CDN." Accurate enough to sign off?**

It's for an MCP tunnel on Claude Enterprise.

**Answer:** Add a qualifier before signing. The TLS session between Anthropic and your proxy holds up against a content delivery network (CDN) that does nothing beyond forwarding or logging traffic on that hop; it can't read the requests or their credentials there.

A compromised CDN is outside that protection. It can steal both the connect token and the setup token in transit, or steal an Owner's claude.ai session. The TLS session doesn't prevent it from then adding a certificate authority of its own and receiving your requests. A safer wording: "On the Anthropic-to-proxy hop, tunnel TLS protects against a CDN that only forwards or logs."